Per-message `effort` sets Claude's effort level at the message level, through the `output_config` of a system message. The feature is in beta on the Claude API, Claude Platform on AWS, Amazon Bedrock, Google Cloud Vertex AI and Microsoft Foundry, and its beta name is `mid-conversation-output-config-2026-07-01`. On the Claude API and Vertex AI, any organization that sends the header can use it. The list of supported models differs from one platform to another.